**I registered `on('*', hook)` in my Claude Code mod, figuring the star catches everything. Why do I never see telemetry events?**

The `'*'` wildcard matches most events, but the telemetry events are left out of it. To handle one of those, register the hook (your event handler) under the telemetry event's own name and pass the filter `{ to: 'collector' }` as the second argument to `on`.

Wildcards are otherwise valid as the event name, and they can be narrower than a lone star. `'classic.*'` matches every settings hook event:

```javascript
// Most events, but not telemetry events
on('*', hook)
// Every settings hook event
on('classic.*', hook)
```

In both lines, `hook` is the JavaScript function that Claude Code runs when a matching event happens.